**Q: Surely a restore overwrites the existing database, so free space isn't a concern? Self-hosted Claude Managed Agents.**

It doesn't overwrite. A restore of self-hosted Claude Managed Agents loads the backup into a second database, and your current database stays on disk until you delete it yourself. You need disk space for two databases.

Two other preparations belong alongside the disk check. Prepare the old release's files, meaning its archive and settings, and turn off idle cleanup if you haven't already done so. The old release is the one that the backup came from. If you're restoring without changing releases, it's the release that you currently run.